**Keeping Claude's reach in a Slack workspace contained**

An administrator who wants to limit where Claude speaks up in Slack starts from a built-in boundary: in channels, replies come only in places where the app was added and someone addressed it. To tighten things beyond that, the administrator uses the Claude Tag restriction controls. These let an organization decide who may invoke Claude, handle guest and Slack Connect channels, set a version per scope, confine Claude to selected channels, hand off administration or a channel's setup, and quiet or remove Claude Tag.